Mode 1 of the renewal-tracker skill, in the commercial-legal plugin of Anthropic's claude-for-legal repository, handles handoffs from contract review. When the saas-msa-review or vendor-agreement-review skill finds a renewal clause, it passes along a record, and renewal-tracker tells Claude to append that record to the renewal register. If the register already holds an entry for the same counterparty, Claude is to ask whether the new record is a replacement (a renewed agreement) or an additional agreement.